**Reading a Workspace's details in Terraform**

To read the details of an Anthropic Workspace from a Terraform configuration, the one input needed is the Workspace's ID. That ID goes into the String argument `workspace_id`, which is required. Nothing else can be set: the remaining attributes, such as the Workspace's name and tags, are all read-only. The Anthropic Terraform provider offers this lookup as the `anthropic_workspace` data source.